During a handover, a site reliability engineer at a retailer must record where each agent environment runs: with Anthropic, or hosted by the company itself. She would rather read this from Terraform than ask around.

The `anthropic_beta_environment` data source in the Anthropic Terraform provider (public beta) carries the answer in its read-only `config` attribute, which holds the environment configuration. That configuration is one of two types: Anthropic Cloud, under `config.cloud`, or self-hosted, under `config.self_hosted`. The two differ in detail. `config.cloud` contains nested `networking` and `packages` attributes, while the nested schema for `config.self_hosted` lists no attributes, so there are no further fields to read beneath it.

```hcl
variable "environment_id" {
  type = string
}

data "anthropic_beta_environment" "handover" {
  environment_id = var.environment_id
}

output "environment_config" {
  value = data.anthropic_beta_environment.handover.config
}
```